Picture a chat that begins on Claude Fable 5.1 and hands its third message to Claude Opus 5.5. The history still holds two thinking blocks of Fable 5.1 reasoning, which Opus 5.5 has no ability to read. Their presence doesn't cause an error. They are dropped for that one request and aren't billed, and the answer is produced without them. Any thinking block that a newly chosen model can't use gets the same treatment from preserved thinking on the Claude API.